A graduate student comparing community rules across open-source projects wants to know whether one Anthropic repository wrote its conduct rules from scratch or borrowed them. The repository is anthropics/claude-tag-plugins on GitHub, which holds plugins connecting the @claude agent to common SaaS services.

Its CODE_OF_CONDUCT.md gives the lineage in an Attribution note. The document is adapted from the Contributor Covenant, version 2.0, available at https://www.contributor-covenant.org/version/2/0/code_of_conduct.html. One part has a separate origin: the Community Impact Guidelines, the four-step scale that community leaders follow when deciding consequences for a violation, were inspired by Mozilla's code of conduct enforcement ladder at https://github.com/mozilla/diversity. For common questions about the code, the document points to the FAQ at https://www.contributor-covenant.org/faq. The student can record two credits: the Contributor Covenant 2.0 for the text, and Mozilla for the enforcement ladder.